Windsor.ai for Social Media, a connector in the Claude marketplace, can make four groups of changes on YouTube. It uploads videos. It replies to and moderates comments. It edits titles, descriptions, tags and privacy. It adds videos to playlists or removes them. The listing for the connector says that Claude asks the user to confirm each change before it runs.